Cache Diagnostics and response usage data are the two tools for checking prompt caching on the Claude API. Usage data comes first: it confirms whether cache reads are happening, and it should be trusted over a reading of the code. Cache Diagnostics serves the harder case, where cache reads have fallen and nothing visible explains the drop. In that situation it shows what changed.